A backend developer at a retail company changes a Claude Code option in his own configuration, yet the tool keeps behaving as the IT department set it. He wonders whether he made a mistake or whether something is outranking his choice.

If IT deployed the setting through an MDM tool such as Jamf, Iru (Kandji) or Intune, or through Group Policy, his change cannot take effect. Claude Code managed settings deployed this way sit at the top of the settings precedence order, the ranking that decides which value wins when sources disagree, and users cannot override them.

He can run `/status` and look under **Setting sources** for an entry such as `Enterprise managed settings (plist)` on macOS or `Enterprise managed settings (HKLM)` on Windows. Full documentation on managed settings and precedence is at https://code.claude.com/docs/en/settings#settings-files.